**Q: I'm building an agent that has to edit contracts. Should I give it a separate tool for each editing operation? What did Curative do?**

Curative, the employer health insurer that built the provider-contracting agent Gwen on Claude, advises starting with one general tool. The team tried a set of separate tools first. CEO Fred Turner said that approach "doesn't work that well, because redlining is quite complex." Redlining means marking up proposed changes to a contract. Turner described what replaced it: "What we found works best is that the model just has one tool, which is run Python, and it does all the redlining with a docx library. It works beautifully." Gwen runs mostly on Claude Opus.